Spend limits, card pausing and card closing are the example features that one Claude marketplace listing cites when it promises deeper control over payments. The listing attributes this control to an AI-powered virtual card agent, which it says helps users make changes programmatically and at scale. The plugin described in these terms is Privacy.com.